**`telemetry_destinations().test()` (Anthropic Rust SDK, beta)**

`test(TelemetryDestinationTestParams)` on `client.beta().organization().telemetry_destinations()` tests one of an organization's telemetry destinations. In the Anthropic Rust SDK, this beta method sends `POST /v1/organizations/telemetry_destinations/{destination_id}/test`, with `destination_id` selecting the destination. Awaiting it returns `BetaTelemetryDestinationTestResponse`, a separate type from the `BetaTelemetryDestination` that `create`, `retrieve` and `update` return.

```rust
// params: TelemetryDestinationTestParams; returns BetaTelemetryDestinationTestResponse
client.beta().organization().telemetry_destinations().test(params).await
```